# Worked example: a Monday operating pack

The report-builder skill in Anthropic's Small Business plugin turns a business owner's request into a report spec, a written definition of the report. Its reference includes a sample in which an owner says: "Every Monday: sales by location vs last year, AR aging, labor percent." AR stands for accounts receivable, and AR aging sorts unpaid invoices by how late they are.

The resulting sample spec:

```
Report name:  Monday operating pack
Cadence:      weekly, Monday
Period:       trailing 7 days
Comparison:   same 7 days last year
Grouping:     location

Metrics:
  Sales          =  sum of invoice totals, excluding tax   [QuickBooks]
  AR aging       =  open invoices bucketed 0-30 / 31-60 / 61+ days past due   [QuickBooks]
  Labor percent  =  payroll expense / net revenue          [QuickBooks]

Sources:      QuickBooks
Notes:        Labor measured against revenue, not total costs (confirmed).
              AR aging is company-wide, not split by location.
```

**What was inferred.** The metric, grouping and comparison came straight from the owner's sentence, so they needed no question.

**What was asked.** Two points were unclear: the denominator for labor percent and the grouping for AR aging.

**How the metrics are defined.** All three draw on QuickBooks. Sales adds up invoice totals and leaves out tax. AR aging puts open invoices into buckets of 0-30, 31-60 and 61+ days past due. Labor percent divides payroll expense by net revenue. The skill wants formulas written out rather than implied, since "labor percent" means nothing on its own while the division can be checked.

**Where the answers went.** Both clarifications appear in Notes. The skill tells Claude to record ambiguity there instead of silently resolving it, and to write down what the owner said, because six months later that note is the only record of why a number is calculated the way it is.